Volunteers at a community radio station have been copying attachment details out of claude.ai by hand so that a developer can fetch show scripts and playlists later. The developer would like to discover those items automatically.

The Compliance API for Claude Enterprise downloads files and artifacts by ID and, with one exception, offers no standalone list of them. IDs come from Get chat messages, in each message's `files`, `generated_files` and `artifacts` arrays, or from the project attachments endpoint for project-level uploads. The exception is List code artifacts, which independently lists artifacts such as Claude Docs documents.

The crawl therefore pages through List chats, reads each chat's messages, reads project attachments, and calls List code artifacts separately. Each ID is stored with its origin, because the origin, together with whether content or metadata only is wanted, selects the endpoint to call.